An electrician landed a new commercial customer who has paid only two invoices so far, and he asks how a forecast can judge when the next payment will come. The cash-flow-snapshot skill in Anthropic's Small Business plugin has a default for thin history. When fewer than 3 payments exist for a customer, it uses the population mean as the point estimate and applies a ±30% variance band. One of the skill's example risk flags covers this case: "Only 2 payments on record for Customer Y — confidence band set to default ±30%."

The default is not applied just because the data came from a file. On CSV data with at least 3 payments per source, the skill computes the band from the actual payment variance and does not assume ±30%.